**Our outbound proxy wants a brand-new auth header for each connection. Does Claude Code's self-hosted runner handle that?**

It does. Claude Code 2.1.238, released August 20, 2026, added two options to `claude self-hosted-runner` for this setup: `--proxy-authorization-command` and `--proxy-authorization-file`. They were added for egress proxies, meaning proxies that outbound traffic passes through, that require a freshly issued `Proxy-Authorization` header on every connection. If your proxy has that requirement, these are the options to configure on the runner. Both belong to the `claude self-hosted-runner` command, and `claude --version` tells you whether your installation is 2.1.238 or newer.